A marketing agency owner has a short list of good-fit companies. Her worry is that a people search will pull in chief marketing officers from anywhere, not from the companies she just vetted.

The `/apollo:prospect` skill in the Apollo plugin prevents that by scoping its people search. In step 4, finding decision makers, it uses `mcp__claude_ai_Apollo_MCP__apollo_mixed_people_api_search` with:

- `person_titles` and `person_seniorities` taken from the ideal customer profile (ICP), her plain-English description of the buyer
- `q_organization_domains_list` scoped to the domains of the companies enriched in the previous step
- `per_page` set to 25

Titles and seniority decide which roles qualify, and the domain list limits results to the enriched companies. The people found here go on to the lead enrichment step.